**Relative paths as references in `ant apply`**

In files handled by `ant apply` (Anthropic CLI), one Managed Agents resource points to another by a path resolved from the file that contains it, not by ID. An agent uses `skills: [../skills/pr-summary]`; a deployment uses the keys below. The command pulls in whatever the passed files reference, applies those items in dependency order and substitutes the real IDs.

```markdown
---
# deployments/nightly.md (reference fields only)
agent: ../agents/summarizer.md
environment_id: ../environments/cloud.yaml
---
```